**I'm new to this. My skill loads in the Claude Agent SDK and I've set `skills` to `"all"`, yet Claude ignores it when I ask for help. Did I write the skill wrong?**

Your next suspect is the description. Skills are model-invoked: Claude decides for itself when to use one, and it invokes a skill when a request matches that skill's description. Make the `description` field in the frontmatter of `SKILL.md` specific, and include keywords relevant to the requests the skill should handle. Here is a frontmatter block that names its task:

```markdown
---
name: security-check
description: Run a security vulnerability scan
---
```

The Agent Skills best practices guide has more advice on writing effective descriptions. You can also run the skill directly by sending `/security-check` in a prompt.